Sending a refused Claude batch request to a different model means rebuilding it first. In Python, for a refused result `entry` and a `prompts` dictionary of original prompts keyed by `custom_id`, keep the ID unchanged and put the second model in `params`:

```python
retries.append({
    "custom_id": entry.custom_id,
    "params": {
        "model": "claude-opus-4-8",
        "max_tokens": 1024,
        "messages": [{"role": "user", "content": prompts[entry.custom_id]}],
    },
})
```

Once every refusal is in the `retries` list, and provided that list is not empty, submit it with `client.messages.batches.create` and read the new batch ID from the returned object:

```python
if retries:
    batch = client.messages.batches.create(requests=retries)
    print(batch.id)
```